**Changing models from a phone without resetting effort**

On the train home, Diego checks a Claude Code session from the Claude mobile app and switches it to a model he has never used. He had saved a particular effort level for the previous model and expects to set it again, as was his habit after every switch.

He can skip that step. Claude Code 2.1.332 (November 25, 2026) changed model switches made from the Claude mobile app or claude.ai to keep the effort level saved for the previous model when none is saved for the new one. Since Diego has saved nothing for the new model, his earlier level carries over.

Two conditions define the behavior. The switch must come from the mobile app or claude.ai, and the new model must have no saved effort level of its own.